An organization running Claude Desktop on 3P that wants to know how much a given piece of work cost, such as the work done for each client it bills, can attach labels to that work. The administrator sets up a label such as `client`, and users supply its value. That value travels with the work's usage to the organization's collector, and it can go to the model provider as a request header too (from Claude Desktop 19.28495.1). This labeling feature, in beta and available from version 18.57950.1, is called usage tags.